Deeper or lighter reasoning from Claude Sonnet 5.6 cannot be obtained with a token budget or by turning thinking off, since the Claude API rejects either attempt with a 400. Claude Opus 5.5 and Claude Opus 5.6 follow the same rule. All three start at `medium`, while Claude Opus 5 starts at `high`, so Ruby SDK code migrated from Claude Opus 5 that wants `high` has to state it. The control that sets this level is `output_config.effort`.